**What did Claude try, and did it need approval?**

For any turn in Claude for Excel, PowerPoint, Word, or Outlook, an administrator with a custom OpenTelemetry collector can check what Claude attempted, what came back, and whether approval was required up front. The attempt is in `tool.input`, the outcome in `tool.output`, and the approval requirement before the tool started in `tool.accept_decision`. A tool can still ask the user later, during its run. These Claude for M365 attributes are on the `agent.tool_execution` spans, reached through the trace ID of the turn's `agent.query` span and sorted by timestamp.